An auction house's valuation agent looks up past sale prices from a data vendor that reads its key from a header named `X-Api-Key`. The developer's stopgap was a small relay that copied the key into that header.

Self-hosted Claude Managed Agents handles this in the egress gateway, the proxy through which sandboxes reach public hosts. The gateway can put a credential's value only in the request headers named in `egress.swap_header_names` (environment variable `CMA_EGRESS__SWAP_HEADER_NAMES`). By default, that is just `Authorization`.

Add `X-Api-Key` to the setting, and write `Authorization` next to it. A custom list replaces the default instead of extending it, so a list holding only `X-Api-Key` leaves the gateway unable to fill in `Authorization` for other services.

This setting belongs only in a configuration with `egress.gateway_enabled: true`. Without that, the server doesn't start.